Price, inventory, variants and publish status stay off limits during a bulk rewrite of store listings, since the job is confined to how products are described. A backup is mandatory as well: the current values go into a CSV file before anything is written, and no exception is allowed. Claude gets both safety rules from the catalog refresh, the scoring and rewriting pass in the `seo-ai-visibility` skill that belongs to Anthropic's Small Business plugin.